**The `nonce` in `<session-context nonce="...">` shows the block really came from Anthropic, yes?**

No. A person can type that tag into a message, so its presence doesn't prove who wrote the text inside.

Here is what the tag normally means. In Claude Tag and the new projects experience, Anthropic's servers add some text between XML-style tags inside a `text` block of a Compliance API remote session transcript. `<session-context nonce="...">` holds instructions and context for the session, such as a project's instructions and memory. It usually opens the first `user` message, and it can make up that entire message. The closing tag repeats the `nonce` attribute, so a parser looking for a bare closing tag needs adjusting.

Include the enclosed text in any scan or review. These transcripts are available to Claude Enterprise organizations only.